A fitness studio owner wants Claude to compare members by when they joined, but his attendance export has no column for join dates. He considers asking anyway.

Claude Academy's Claude 101 course has a cautionary example. Rio, a program director testing AI on quarterly data he had already analyzed, asked it to look at results based on when participants enrolled. This is cohort analysis, which groups people by their enrollment time. Rio learned that the AI needed enrollment dates in the data to do it. Without them it tried to infer the dates, which he did not want, and he made a note to cross-reference those results later.

For the studio owner, the fix is to add the real join dates to the data before asking Claude for the comparison. Any results that rest on inferred dates should be cross-referenced against his records.